# A conversation about connector demand and connector access

A new administrator at a Claude Enterprise organization brought her dashboard plan to a colleague.

"I want two panels," she said. "What people are asking for, and what they already have. I planned to count `admin_request_created` in the Activity Feed."

"That tells you a member asked for a connector in claude.ai," he said. "The member is the actor and `request_type` is `enable_connector`. The connector isn't named, so you can't group by it."

"Where do I get names?"

"From the Connectors API, part of the Admin API. It's in beta, and organizations with HIPAA readiness enabled can't use it. With the Compliance API on, your Compliance Access Key reads it through `read:compliance_org_data`, provided you send `anthropic-beta: ce-connectors-2026-09-16`. Call `GET /v1/organizations/connector_requests`. Each connector that current members asked for gets one entry, marked `pending`, `approved` or `denied`, showing who decided. Append `/{directory_connector_id}` for one entry, and `/requesters` after that for every time a current member asked."

"And the second panel?"

"`GET /v1/organizations/connectors`, or `/connectors/{connector_id}` for one. You'll see whether each is on, the tools it restricts and who added it. Connectors that Anthropic added are in the list too."

She asked about differences between custom roles. He pointed to `GET /v1/organizations/connectors/{connector_id}/rbac_roles`, which returns what each custom role allows on that connector.

"Last one: when did a connector arrive?"

"Look for `mcp_server_created` in the feed. It's recorded when a key's approval adds the connector or an owner adds it in claude.ai. Adding it is how an owner approves, and then it's normally the only activity recorded."